While debugging a home energy app, a developer notices that the conversation was re-uploaded automatically during a long heat-pump diagnostic. She wonders whether the library rewrote, merged or refreshed the tool results it resent.

It did none of those things. The app uses async tools together with the SDK's helper for message threads, a Claude Messages API beta (header `message-threads-2026-08-12`) that keeps a conversation on the server briefly. A replay sends the full conversation in a new thread. In the helper's replay, a running result (sent while the diagnostic is still going) and a late result (its output, delivered afterwards) are each resent as her code originally sent them.

One limit applies. A call to the helper can fail before a response starts, and an API error counts as such a failure. The helper then drops the messages given to that call, and her code has to send them again.